After a developer's own search code has chosen which tools Claude should get, two things make them load through the Claude API. First, the chosen tools have to be defined in the top-level `tools` parameter, normally deferred with `defer_loading: true`. Second, the reply to Claude's call of the custom search tool has to point at them by name. That reply is a standard `tool_result` whose content array holds `tool_reference` blocks, as in this one selecting `get_weather`:

```json
{
  "type": "tool_result",
  "tool_use_id": "toolu_your_tool_id",
  "content": [{ "type": "tool_reference", "tool_name": "get_weather" }]
}
```